**Quiz: app-wide and history shortcuts in Claude Code**

These questions use Claude Code's default keybindings. The `app:` actions belong to the `Global` context, meaning they apply everywhere in the app.

**1. Which key shows Claude's to-do checklist, and is that the same as `/tasks`?**
Ctrl+T, through `app:toggleTodos`, toggles the checklist's visibility. It is not the same as `/tasks`, which is the background-task view.

**2. A user presses Ctrl+D once and Claude Code stays open. Why?**
`app:exit` asks for confirmation: Ctrl+D has to be pressed twice within 800ms.

**3. What does Ctrl+C do?**
It runs `app:interrupt`, which cancels the current operation.

**4. How do you switch the verbose transcript on or off?**
Press Ctrl+O, the key for `app:toggleTranscript`.

**5. Which shortcut brings back the latest artifact?**
Ctrl+] runs `app:openArtifact` and reopens the session's most recent artifact.

**6. Which `Global` app action has no default key?**
`app:redraw`, which forces a terminal redraw. It can be given a key in `~/.claude/keybindings.json`:

```json
{
  "bindings": [
    { "context": "Global", "bindings": { "meta+r": "app:redraw" } }
  ]
}
```

**7. Name the three actions for command history and their keys.**
`history:search` opens history search with Ctrl+R. `history:previous` moves to the previous item with Up, and `history:next` moves to the next item with Down.